Picture a turn in which Claude sends `left_click` followed by `type`, and the click returns an error. Your hand-written loop, built on the beta browser toolset in Anthropic's Python or TypeScript SDK with no tool runner, must leave `type` unexecuted. It must also include a `tool_result` for `type` in the next `user` message, next to the click's error result. This pairing of skip and answer follows from the browser use tool's requirement to stop at the first failed call in a turn. The skipped call's answer is itself an error result.